**A federated admin token can't manage organization webhooks**

When Terraform fails to manage organization webhooks under federation, look at which workspace the token is tied to. It must be your organization's default workspace. Adding `workspace_id` to the Anthropic provider block isn't a way out, as the argument isn't allowed with this credential. The tie comes from the federation rule's workspace or, for a rule spanning more than one or all workspaces, from the profile file's own `workspace_id` setting. The credential in question is a federation token scoped solely to `org:admin`, which the Anthropic Terraform provider counts as organization-level.